Dmitri has Claude Code tidy up build machines, and he added an allow rule plus a `PreToolUse` hook returning `"allow"` so deletions go through. One delete command still stops for approval.

Claude Code treats some deletions specially. No permission mode auto-approves recognized `rm` and `rmdir` critical-path removals, or Bash commands flagged `Dangerous rm operation not ruled out`, apart from those that the auto mode classifier (the model that reviews actions in auto mode) decides. If Dmitri's command is a critical-path removal, his setup can't clear it: no allow rule and no `PreToolUse` hook `"allow"` approves one.

Two further exceptions exist. The sandbox's auto-allow mode can approve some removals in inline scripts. In `bypassPermissions` mode, which is for isolated containers and VMs only, he can turn off the prompt for dangerous `rm` commands.